A moving company's quote tool has accumulated agents named "quotes-copy", "quotes-new" and "quotes-new-2". Its developer clones the agent for every change so that one branch office can try it before the others do. Claude Managed Agents (beta) makes the clones unnecessary, because agents are versioned and each session, meaning one agent instance within an environment, can be pinned to a version. When `agent` is an object with `type: "agent"`, an `id` and a `version`, the session runs exactly that version. In Python, with `branch_version` looked up per office:

```python
pinned_session = client.beta.sessions.create(
    agent={"type": "agent", "id": agent.id, "version": branch_version},
    environment_id=environment.id,
)
```

The pilot office gets the new number while the rest stay on the old one, so the rollout is staged independently. Passing the ID as a bare string would give new sessions the latest version.